**How soon a settings change reaches running Claude Code sessions**

An administrator who edits settings on a Claude apps gateway should expect running Claude Code sessions to pick up the edit at their next hourly poll, except for those changes that take effect only when Claude Code launches again. At startup, a session signed in with `/login` receives the settings and enforces them at the managed settings tier. What is loaded and refreshed this way is the gateway policy.